A maintainer has inherited an older TypeScript connector that lets LLMs query a library's catalog. Its `package.json` lists `@modelcontextprotocol/sdk`, and he wants to move the project to the current release of that toolkit.

That package is v1 of the TypeScript SDK for MCP (Model Context Protocol). According to the mcp-builder skill in Anthropic's anthropics/skills GitHub repository, v1 receives only bug and security fixes, while v2 (`@modelcontextprotocol/server`) is the current stable release. The skill gives one command that migrates a project from v1 to v2:

```
npx @modelcontextprotocol/codemod@latest v1-to-v2 .
```

The command runs `@modelcontextprotocol/codemod@latest` through `npx` with the argument `v1-to-v2` and a final dot. The skill also warns against mixing the two versions in one project.